**Inject-then-delete and its cache-safe replacement**

Inject-then-delete describes a reminder that is inserted for one Claude API request and removed on the next. The removal rewrites earlier message content, so the previous prompt is no longer a byte-identical prefix and the prompt cache is invalidated from there. The replacement needs no beta: put the reminder in a text block after the `tool_result` blocks of the user message and keep every earlier copy in the transcript. The history then only grows at its end.